Priority Tier is applied to each model independently when a Claude API request uses the beta advisor tool, in which an executor model performs the task and consults an advisor model for guidance. A Priority Tier commitment held on the executor model covers that model and does not extend to the advisor. The advisor's calls get Priority Tier only when your organization holds a commitment on the advisor model as well.